**Hooking into the approval dialog**

Some tool calls in Claude Code cannot proceed until someone decides whether to permit them. At that moment, when Claude Code is about to ask you, it runs any hooks registered for the event named `PermissionRequest`. This is the place to skip the approval dialog for calls you always allow. Scope such a hook tightly: an auto-approving hook with an empty matcher or `.*` would approve every tool permission prompt, file writes and shell commands included.